**I've written my values file for the self-hosted Claude Managed Agents server. How do I install it on Kubernetes and check that the environment key got created?**

From the top directory of the release archive (access comes through your Anthropic account team), install the chart and then read the log of the environment job:

```bash
helm install cma-server kubernetes/server/chart --namespace cma-server -f cma-server-values.yaml --wait
kubectl -n cma-server logs job/cma-server-environment-default
```

With `environments` listing `name: default` and `namespace: cma` in `cma-server-values.yaml`, the install creates the environment `default` and stores its key in the Secret `cma-environment`. That Secret is in `cma`, the sandboxes' namespace, although the server runs in `cma-server`. The log command confirms it by printing one line that starts `filled Secret cma/cma-environment`.